**I need a structure like `{ "a": [1, 2], "b": [3, 4] }` as a `JsonValue` for the Claude API. Do I wrap every inner element one by one in Java?**

No wrapping of inner elements is needed. In the Anthropic Java SDK, `JsonValue.from(...)` turns a `List` into a JSON array and a `Map` into a JSON object, and the two can be nested arbitrarily. Build the structure from ordinary Java collections and call `from` once on the outside:

```java
import com.anthropic.core.JsonValue;
import java.util.List;
import java.util.Map;

// ["Hello", "World"]
JsonValue array = JsonValue.from(List.of("Hello", "World"));

// { "a": 1, "b": 2 }
JsonValue object = JsonValue.from(Map.of("a", 1, "b", 2));

// { "a": [1, 2], "b": [3, 4] }
JsonValue nested = JsonValue.from(Map.of("a", List.of(1, 2), "b", List.of(3, 4)));
```

The last line, `nested`, is the structure that you asked for.